**Q: Our team maintains a growing set of Claude Code slash commands. Are there recommended testing habits for the long run?**

The plugin-dev command-development testing guide (anthropics/claude-plugins-official) lists seven best practices:

1. Test early and test often, validating as you develop.
2. Automate validation, using scripts for repeatable checks.
3. Test edge cases rather than only the happy path.
4. Get feedback by having others test before wide release.
5. Document tests, keeping the scenarios for regression testing.
6. Monitor in production, watching for issues after release.
7. Iterate, improving the command based on real usage data.

The last two practices apply once a command has been released and people are using it.